The release manager at a game studio spent two years getting commits, tests, builds and deployments to run smoothly. When colleagues propose an AI tool to help update older code, he asks whether the team will have to rebuild that routine around it.

By the standard in Anthropic's Code Modernization Playbook, they should not have to. The playbook says agentic coding solutions must integrate seamlessly with existing development workflows and toolchains. It lists four kinds of tools that should work naturally with AI assistance: version control systems, testing frameworks, build tools and deployment pipelines. The condition it sets is that this requires no changes to established processes. He can test a candidate against each of the four and count any forced process change as a mark against it.